A user asking "which model should I use" or "what's the cheapest config that still passes" wants a sweep across models and parameters, while one asking "is my eval any good" or saying "review my eval" wants the evaluation itself checked. Anthropic's eval-audit-and-sweep workshop skill uses these example phrases to route requests, sending the model and cost questions to Phase 2 (sweep) and the eval-quality requests to Phase 1 (audit).